**Restoring fullscreen scroll acceleration in Claude Code**

In Terminal.app, Ghostty and Rex, scrolling in Claude Code's fullscreen view has no acceleration by default since version 2.1.352, which switched the default to off for them. Anyone who prefers the accelerated scrolling can bring it back. The way to do so is to give the value `true` to the setting `wheelScrollAccelerationEnabled`.